**Q: Claude Desktop on 3P: which settings turn on auto-delete? Can I do Code only?**

Yes, you can. Session retention in Claude Desktop on third-party (3P), which permanently deletes idle sessions and their stored files from people's devices, uses one setting per kind of session:

- `chatSessionRetentionDays` for chat sessions
- `coworkSessionRetentionDays` for Cowork sessions
- `codeSessionRetentionDays` for Code sessions

An admin sets each one to a number of days. Any kind whose setting is left unset has its sessions kept. To delete only idle Code sessions, give `codeSessionRetentionDays` a number of days and leave the other two unset, and chat and Cowork sessions will stay on the devices.